Opening a Linked billing app to every eligible customer takes two actions from you and usually one from Anthropic. You prove your domain and publish, and Anthropic reviews the app. The review is skipped when Anthropic invoices your organization for API usage. Before any of that, only people whom you have named as test users can link their organizations. This starting phase of a new app, in the Claude Platform OAuth beta, is called testing.